**Q: My Claude Code status line script crashes on startup because `rate_limits` isn't in the input. Bug?**

That's expected behavior. Claude Code includes `rate_limits` in the status line JSON only when two conditions hold. First, you are a claude.ai Pro, Max, or Ultra subscriber, or you are behind a Claude apps gateway that has spend limits. Second, the first API response has already been received, so even an eligible account has no such object before then.

Treat the fields as optional. Use `// empty` in jq, `data.get('rate_limits', {})` in Python, or optional chaining such as `data.rate_limits?.five_hour?.used_percentage` in Node.js. When nothing comes back, print a fallback like the model name alone instead of letting the script fail.